**From hosted tools to a hosted agent**

*Q: I like that Anthropic runs web search and code execution for me. Is there an equivalent for a whole agent, not only single tools?*

A: Yes, managed agents. On Claude Platform, server tools such as web search, code execution and web fetch follow a "hosted by Anthropic" model: you declare a tool in the `tools` array, and Anthropic executes it on its infrastructure. Managed agents extend that same idea from one tool to the entire agent. The difference is scope. A server tool hands a single capability to Anthropic, while managed agents are the option to look at when you want the whole agent hosted by Anthropic.